**Questions and answers: tool permission policies in `anthropic_beta_agent`**

The Anthropic Terraform provider's `anthropic_beta_agent` data source retrieves a Claude Managed Agents agent, including the per-tool entries under `tools.agent_toolset_20260401.configs`.

*Which tools have an entry under `configs`?*
There are eight. In alphabetical order they are `bash`, `edit`, `glob`, `grep`, `read`, `web_fetch`, `web_search` and `write`.

*What does the entry for `edit` contain?*
It contains two read-only attributes. The Boolean is called `enabled`, and the nested object is called `permission_policy`. The entries for `bash` and `glob` are built the same way.

*What is `permission_policy`?*
It is the permission policy for tool execution, and its type is Attributes rather than String.

*Which options does a policy have?*
For `bash`, `edit` and `glob` there are three read-only nested options: `always_allow`, `always_ask` and `auto`. The full paths for `edit` are these:

```
tools.agent_toolset_20260401.configs.edit.permission_policy.always_allow
tools.agent_toolset_20260401.configs.edit.permission_policy.always_ask
tools.agent_toolset_20260401.configs.edit.permission_policy.auto
```

*What is inside each option?*
Under `bash` and `edit`, the nested schemas for `always_allow`, `always_ask` and `auto` list no attributes of their own. The three paths above are therefore the deepest points of the `edit` policy schema, and the same holds for their `bash` counterparts.

*Can a configuration set a policy through this data source?*
It cannot, because `enabled`, `permission_policy` and the three options are all read-only here.